Two partner labs with separate, unlinked accounts are running a joint reverse-engineering project on Claude Mythos 5.2. One lab emails the other a saved conversation, exported by a script that keeps only content with visible text, so the second lab can continue it.

Both steps cause trouble. `thinking` blocks hold the model's reasoning, and an application on Claude Mythos 5.2 should pass them back unchanged on every turn, including empty ones. The export script needs to preserve them exactly.

Even an exact export loses the reasoning under the second lab's account, because the API drops Claude Mythos 5.2 thinking blocks that another account produced. A stored conversation should be replayed through the account that produced it, or an account linked to that one. Here, that means continuing it through the first lab's account.